**Q: My understanding is that after linking, every Claude feature we use lands on the customer's invoice. Correct?**

Three features are exceptions. Message Batches, Claude Managed Agents and billable code execution can't bill a Linked billing customer. Once that customer leaves their own Claude API key, you pay for any use of those features on their behalf.

A stricter case exists too. If Anthropic has limited your organization to billing customers, your organization can't use these three features at all. Review which of them your product depends on before you move a customer off their key. Linked billing comes with Claude Platform OAuth, which is a Beta Service: it's prerelease software that can change during the beta, and it might not be suitable for production use.